# Who does what: dividing the work in a code execution request

Three parties take part when a Messages API call includes the Claude API's code execution tool, a tool that lets Claude compute results and handle files in a secure, sandboxed container. The split below uses `claude-opus-5-6` and the Python SDK.

**Your application** declares the tool and sends the message. The entry pairs a dated version (`type`) with the name `code_execution`, and it needs no `anthropic-beta` header:

```python
import anthropic

client = anthropic.Anthropic()
response = client.messages.create(
    model="claude-opus-5-6",
    max_tokens=4096,
    messages=[{"role": "user", "content": "Compute the 200th Fibonacci number"}],
    tools=[{"type": "code_execution_20250825", "name": "code_execution"}],
)
```

**The model**, `claude-opus-5-6` here, judges whether running code would help. If so, it chooses among the capabilities that the tool grants automatically: Bash commands for system operations, and file operations for creating, viewing and editing files, source code included. It may mix both within one request. It ends by presenting its results along with any charts, calculations or analysis it produced.

**The API** carries out each command on the server and feeds the output back to the model before the request finishes.

| Job | Owner |
|---|---|
| Declare the tool | Application |
| Decide whether to run code | Model |
| Run the commands | API |
| Return command output to the model | API |

No row asks the application to execute code or send `tool_result` blocks, so a tool-handling loop is unnecessary for this tool. One case changes the timing. If the model calls one of your client tools (tools your own code runs) alongside code execution, the response holds the code execution call with no result. Send back the `tool_result` blocks for the client tools, and the missing result appears in a later response.